If a Claude Code project (a public beta feature on Pro, Max, Ultra, Team, and Enterprise plans) is using too much of your plan, remember that each running thread is a full session and several can run at once. Two requests in the project conversation help: have Claude keep fewer threads going simultaneously, and have it reply to small questions directly with no new thread. When tasks can do without the largest model, the other options are a smaller model or a lower effort level for threads.